Developers who want help with Claude Code, have feedback to share, or want to talk about their projects with other people using Anthropic's agentic coding tool have a community space on Discord for that. The Claude Code README links to it at https://anthropic.com/discord, and its name is the Claude Developers Discord.